**Debugging a failure: diff against the right moment**

An engineer investigating invalid thinking on Claude Mythos 5.2 compares the failing request with the one sent immediately before it and finds the history identical. That comparison can't clear the request, since the Claude API never looks at the previous call. What matters is the content that stood before each thinking block at the time Claude wrote that block. Models with preserved thinking store a fingerprint of that content, called the prefix, in the block's `signature`, and the prefix check measures the current request against it.